**Q: Our firm already has a commitment with Anthropic. I assume buying Hebbia means a completely separate spend that the commitment can't cover?**

That assumption is mistaken. Hebbia, the Claude-powered financial services AI platform, is available through the Claude Marketplace, and an organization with an existing Anthropic commitment can apply it to the purchase. The Hebbia listing puts it this way: "If you have an existing Anthropic commitment, you can apply it here."

To get started, the listing page has a "Request to buy" option. It also invites buyers to make contact: "Contact our team to find the right path for your organization."